Users watching an agent work through a lengthy turn of tool calls may hear little about how it is going if the model is Claude Fable 5.1, which is inclined to write progress updates sparingly in that situation. Check the prompt for wording that discourages updates and take it out. After that, ask Claude Fable 5.1 directly to report its progress to the user.